Imagine a developer who reacted to the August 13, 2025 deprecation of `claude-3-5-sonnet-20240620` and `claude-3-5-sonnet-20241022` by switching Claude API calls to Claude Sonnet 3.7. On October 28, 2025, the day both Claude Sonnet 3.5 models were retired, `claude-3-7-sonnet-20250219` was itself deprecated. Its retirement followed on February 19, 2026, forcing a second migration. None of the three models is available on Anthropic-operated platforms anymore, and Anthropic lists `claude-sonnet-5-5` as the replacement for each.